At a large logistics company, a small team is building an internal tool that summarizes shift handover notes with Claude on Amazon Bedrock. The central cloud group owns the AWS account, and the team has no wish to look after access keys, roles or account permissions just to call a model.

Bearer token authentication fits this case. Claude on Bedrock accepts a bearer token in place of AWS credentials, which is useful in corporate environments where teams need Bedrock access without managing AWS credentials, IAM roles or account-level permissions.

The team can set the `AWS_BEARER_TOKEN_BEDROCK` environment variable, which the Anthropic SDK reads when resolving credentials from the environment, or hand the token to a client. In the Python SDK, a client for the `bedrock-runtime` endpoint takes it like this:

```python
from anthropic import AnthropicBedrock

client = AnthropicBedrock(
    api_key="your-bearer-token",
    aws_region="us-west-2",
)
```